"Back to the old look" is the menu option that takes Claude on a computer out of the new look, the beta layout rolling out gradually on Free, Pro, Max and Ultra plans. Click your initials or name in the lower left corner, select "Back to the old look," and click "Switch back." Chats and pins stay. On some plans, sections (your own sidebar headings) are hidden until you return to the new look.